**We already have a commitment with Anthropic. Can it go toward Snowflake?**

Yes. Snowflake, the data and AI platform, is available to buy through the Claude Marketplace, and its listing there states, "If you have an existing Anthropic commitment, you can apply it here." The condition is simply that your organization already holds such a commitment with Anthropic. The listing carries a "Request to buy" option and invites organizations to contact the team to find the right path for them. On the marketplace, Snowflake is labeled "AI Data Cloud" and powered by Claude, which runs Snowflake CoCo, Snowflake CoWork and Cortex Agents.